**Q: Someone suggested giving Claude Tag a "runbook" for our request channel. What is that, and is there a special format?**

A triage runbook is your team's own document of settled answers. It has no required format, so keep it in whatever form the team already uses, such as a Google Doc.

It helps when people keep posting the same questions in a Slack channel. With a runbook, Claude works from the team's agreed answers instead of deriving an answer from the channel's history each time. The runbook can sort requests into three groups: those that have a standard answer, those that route to an owner, and those that the team answers itself.